**Before touching app code, I'd like to watch a Claude Opus 5.6 reply stream in from a shell. Can the CLI do that?**

Yes. The `ant` command-line tool sends Claude Messages API requests with `ant messages create`, and the `--stream` flag makes that same command stream the reply instead of returning it whole:

```bash
ant messages create --stream \
  --model claude-opus-5-6 \
  --max-tokens 1024 \
  --message '{role: user, content: "Hello"}'
```

The other flags are the ones a non-streaming call uses: `--model` takes the model ID, `--max-tokens` sets the output limit, and `--message` supplies the user turn with its `role` and `content`.